Mariam is building a Windows desktop app for remote tutoring, and students need to see what the tutor is presenting. She has scattered snippets for starting and stopping the display, but she wants one class that covers everything from the first moment to the end of the session.

The partner-built Zoom plugin in Anthropic's knowledge-work-plugins repository has a screen share subscription guide for the Zoom Video SDK on Windows, and it gives a complete C++ example class, `ScreenShareManager`. The class derives from `IZoomVideoSDKDelegate`, the interface that receives SDK events. It manages the full lifecycle of subscriptions made through the Canvas API, which lets the SDK render a shared screen directly to a window handle. Its constructor takes an `IZoomVideoSDK*` and the share window's `HWND`:

```cpp
class ScreenShareManager : public IZoomVideoSDKDelegate {
private:
    IZoomVideoSDK* sdk_;
    HWND mainShareWindow_;

public:
    ScreenShareManager(IZoomVideoSDK* sdk, HWND shareWindow)
        : sdk_(sdk), mainShareWindow_(shareWindow) {}
```